**Decision guide: should your organization pursue the FDE Residency?**

The Frontier Deployed Engineer (FDE) Residency is the opening program of Anthropic's Claude Frontier Academy, which trains people in hands-on work with Claude. Four questions help establish whether it fits.

**1. Are you an Anthropic enterprise customer or partner?** The Academy starts with these two groups. Anthropic says it will grow to serve more roles over time.

**2. Do you have a candidate who matches the profile?** The Residency is meant for hands-on software engineers who bring three things:

- strong fundamentals
- a record of building with LLMs (large language models)
- experience helping other people adopt AI

**3. Are you prepared to nominate?** Entry to the Academy is by nomination only, and Anthropic sets a high bar for every program. A nominee who is accepted joins a small cohort alongside peers from other leading organizations. The programs are designed by Anthropic practitioners and grounded in real work, and they lead to an Anthropic credential that, according to Anthropic, proves capability.

**4. Is the Residency open to you yet?** It is in early access, limited to a select group of customers and partners. Anthropic expects to expand the program to meet demand.

**Next step.** While access remains limited, you can register interest. The route depends on your relationship with Anthropic: customers contact their Anthropic account team, and partners contact their partner manager.